**Which switch lets Claude actually see visual output from a remote tool, rather than just its text?**

Use the image beta of the MCP connector, the feature that connects the Messages API to remote Model Context Protocol servers. Send `mcp-client-2026-11-21` in the `anthropic-beta` header, and make it your only MCP beta header. Pairing it with another `mcp-client` header returns a 400 error, while beta headers for other features can go alongside it.

Claude then receives each chart or screenshot, and the response includes it unless the API leaves it out. That always happens on Claude Mythos Preview and on Claude 4.7 or earlier models, among other cases.

Connect only servers you trust. Every image reaches Claude before your code can inspect it, and it can contain text meant to steer Claude.